**Can the Claude Enterprise Analytics API compare December 2025 adoption with December 2026?**

No, because one side of that comparison is missing. The Claude Enterprise Analytics API, which reports engagement, adoption, and cost data for Claude Enterprise organizations, has data only for dates on or after January 1, 2026. December 2025 falls before that boundary, so you have no baseline month to compare against.

Treat January 1, 2026 as the earliest date in any query or date picker that you build. The first full calendar month that can act as a baseline is January 2026, which makes January 2026 versus January 2027 the first possible year-over-year pair of calendar months.